**Q: Before I archive a memory store: my understanding is that there's no way to unarchive it. Is that right, and what can I still do with it afterward?**

That's right. According to the Anthropic Terraform provider's documentation for the `anthropic_beta_memory_stores` data source, archiving a memory store can't be undone. Once archived, the store can't be attached to new sessions, you can't create or update its memories, and you can't update the store itself. Four operations remain available: reading its memories, deleting its memories, redacting the versions of those memories, and deleting the store. In the data source, an archived store's `archived_at` attribute holds the RFC 3339 time of archiving, and such stores are listed only when `include_archived` is `true`. The provider is in public beta.